A finance analyst, Oyelaran, asks the operations engineer on his floor to pull up the person who handles billing in their Anthropic organization. Neither of them knows that person's internal identifier. They have an email address and a rough idea of the person's role.

The engineer turns to the `anthropic_organization_user` data source in the Anthropic Terraform provider, which is in public beta. Besides `user_id`, it accepts a nested attribute called `find_one_by`, which has two optional filters. `email` is a String that filters by user email. `roles` is a List of String that filters by role. Their organization is a Console organization, where `billing` is an accepted role value, so the engineer writes:

```hcl
data "anthropic_organization_user" "billing_contact" {
  find_one_by = {
    email = var.billing_email
    roles = ["billing"]
  }
}
```